Five Ruby services at Oskar's company are pinned to different versions of the Anthropic Ruby SDK, and he has to work out which of them already include support for the models that the product team wants to trial.

Each model was added in a specific release:

- `claude-opus-4-7` was added in version 1.35.0 (2026-04-16).
- `claude-opus-4-8` was added in version 1.44.0 (2026-05-28).
- `claude-mythos-5` and `claude-fable-5` were added together in version 1.47.0 (2026-06-09).
- `claude-sonnet-5` was added in version 1.52.0 (2026-06-30).
- `claude-opus-5` was added in version 1.59.0 (2026-07-24).

Oskar can compare each service's pinned version with this list. A service on 1.50.0, for example, includes `claude-fable-5` but predates `claude-sonnet-5` and `claude-opus-5`. Standardising on 1.59.0 or later covers all six models.